Claude Mythos 5 accepts text and images and answers in text. Its context window holds 1M tokens, and its maximum output is 128K tokens. The 128K figure is the limit for the synchronous Messages API. Anthropic makes the model available only to organizations verified through its verification programs, under the ID `claude-mythos-5` on the Claude API.